Whether an instruction applies always or only for a certain kind of task decides where it lives in Claude Code. A naming rule or a convention about file locations holds for all work, so it is written in the `CLAUDE.md` file. A migration recipe or a release checklist, along with its reference material, matters only when that task comes up, so it is packaged as a skill.